The Freeform breakout of Anthropic's agent-sdk-workshop, where participants build an agent for their own use case, suggests starting minimal instead of designing everything up front. The first pass has three moves: uncomment one tool category among the stubs in `config.py`, write a system prompt of three sentences, and run the result from the repo root.

```bash
./workshop breakout freeform
```